Two `using` lines at the top of one file broke the build for a wedding-planning app. Its C# developer imported both message namespaces of the Anthropic SDK, and the compiler now reports that the request class is an ambiguous reference.

The official Anthropic C# SDK defines `MessageCreateParams`, the parameters of a request to Claude, twice: once in `Anthropic.Models.Messages` and once in `Anthropic.Models.Beta.Messages`. The correct one is whichever matches the client path being called. A `client.Messages.*` call takes the non-beta class, and a `client.Beta.Messages.*` call takes the beta class. If the file calls only one path, the developer deletes the other import. If it calls both, C# aliases keep the two apart:

```csharp
// for client.Messages.*
using NonBetaParams = Anthropic.Models.Messages.MessageCreateParams;
// for client.Beta.Messages.*
using BetaParams = Anthropic.Models.Beta.Messages.MessageCreateParams;
```